This Claude API error reports altered thinking blocks, the blocks that hold Claude's reasoning:

```text
messages.{i}.content.{j}: `thinking` or `redacted_thinking` blocks in the latest assistant message cannot be modified. These blocks must remain as they were in the original response.
```

It means that a thinking block was edited, reordered, or dropped from a run of blocks. The word `latest` is misleading, since the changed block can sit in any assistant turn. Send every assistant turn back exactly as it came, `redacted_thinking` blocks included.